**Signing out or switching accounts ends Claude Code Remote Control**

Remote Control, which makes a Claude Code session available on your other devices, depends on the sign-in of the app running that session. Switching the app to another Claude account stops it with `Remote Control stopped — the app running this session is now signed in to a different Claude account`. Signing the app out of Claude also stops it, and the text is then `Remote Control stopped — the app running this session is signed out of Claude`.